**Half our codebase emits `function_call` and the other half `tool_calls`. Must we unify before evaluating Claude?**

You can run the evaluation first. Claude's OpenAI SDK compatibility layer handles both of OpenAI's function calling styles. On the definition side, `name`, `description` and `parameters` are fully supported in `tools[n].function` and equally in `functions[n]`. In conversation history, `assistant` messages fully support `tool_calls` as well as `function_call`.

The two styles also share a limitation: `strict` is ignored in either kind of definition. When you do unify, pick `tools`. OpenAI has deprecated the `functions` field and recommends `tools` in its place.